The Accuracy checks in the earnings-analysis skill's quality checklist, from Anthropic's anthropics/financial-services repository, contain five items to verify before publishing an earnings update. Numbers must match the company's reported results exactly. The math behind estimates and valuation must check out. The ticker, company name and numbers must be free of typos. Charts must match the text that describes them, and the date must be current.